A staff bioinformatician has to hand finished files to two groups: one ran a DNA variant study and the other studied chromatin accessibility. He needs to know where each set of results landed. The nextflow-development skill, in the bio-research plugin of Anthropic's knowledge-work-plugins repository, gives the key output locations in Step 6.

For the nf-core sarek pipeline, which does variant calling, VCF files are in `results/variant_calling/*/` and BAM files are in `results/preprocessing/recalibrated/`. For the nf-core atacseq pipeline, which handles ATAC-seq data, peak calls are in `results/macs2/narrowPeak/` and coverage tracks are in `results/bwa/mergedLibrary/bigwig/`.

So the variant group gets the contents of the first two locations, and the chromatin group gets the last two. All four paths start with `results`, the output directory that the skill's run command sets with `--outdir results`.